**What's the term for Claude calling several tools at once, and do I get any say over it? Some of my agents would benefit, but one of them really should go a step at a time.**

The term on Claude Platform is parallel tool use, and the calls themselves are parallel tool calls. You do get a say: parallel tool calls can be enabled, and they can be disabled. For your setup, that means enabling them for the agents that benefit and disabling them for the agent that should work step by step. Anthropic's Parallel tool use guide covers enabling, formatting and disabling parallel tool calls, along with message-history guidance and troubleshooting.